**One run of claude-md-improver, from request to edit**

This sequence follows the claude-md-improver skill (CLAUDE.md Management plugin, anthropics/claude-plugins-official) through an audit of a repository's CLAUDE.md context files.

**The request.** A user asks to check, audit, update, improve or fix CLAUDE.md files, or mentions "CLAUDE.md maintenance" or "project memory optimization". The skill's description names these as the occasions to use it. The tools it lists for the job are Read, Glob, Grep, Bash and Edit.

**Phase 1, Discovery.** Claude searches the repository:

```bash
find . -name "CLAUDE.md" -o -name ".claude.md" -o -name ".claude.local.md" 2>/dev/null | head -50
```

**Phase 2, Quality Assessment.** Each file that was found is evaluated against the skill's quality criteria.

**Phase 3, Quality Report Output.** The skill's instruction reads "ALWAYS output the quality report BEFORE making any updates." The report, headed "CLAUDE.md Quality Report", first summarizes how many files were found, their average score out of 100 and how many need updating. It then treats each file in turn with a score, a grade, a criterion table, issues and recommended additions. Commands/workflows and architecture clarity are scored out of 20 in that table, while non-obvious patterns, conciseness, currency and actionability are scored out of 15.

**Phase 4, Targeted Updates.** Claude asks the user for confirmation before updating anything. For every proposed change it shows the target file, the addition as a diff or quoted block, and a short reason the change helps future sessions.

**Phase 5, Apply Updates.** The skill can write to CLAUDE.md files, and it does so at this point. With the user's approval, Claude applies the changes with the Edit tool and preserves the existing content structure.